**`SKILL.md` and the custom skill folder**

`SKILL.md` is the one required file in a custom skill, according to the Claude Skills Cookbook (skills/README.md in anthropics/claude-cookbooks). It holds the instructions for Claude. The same folder may also contain an optional `scripts/` directory for Python or JS code and an optional `resources/` directory for templates and data. Notebook 3, `03_skills_custom_development.ipynb`, covers custom skills in more depth.

```
my_skill/
├── SKILL.md           # Required: Instructions for Claude
├── scripts/           # Optional: Python/JS code
│   └── processor.py
└── resources/         # Optional: Templates, data
    └── template.xlsx
```